The data controls API (beta, called on the Claude API) sets a Cloud Storage bucket for Enterprise Frontier Safeguards (EFS), but setting the bucket does not put it into use. EFS, in beta on Google Cloud's Agent Platform, doesn't use the bucket until the customer opts the Google Cloud project in. The setup guide supplied by the Anthropic account team describes how to opt in.